**Q: When members get taken out of a group, what exactly does the Claude Compliance API list? I'm trying to separate humans from service accounts.**

The activity is `group_member_removed`, returned by `GET /v1/compliance/activities` when one or more members are removed from the group in `group_id`. Its optional `member_ids` array contains tagged IDs: user IDs, or service account IDs with the `svac_...` form when a service account was removed. One exception affects your sorting. If the request named a member that was not in the group, that member is listed in `member_ids` as a user ID. A user ID in the array therefore doesn't prove that a person was really in the group and removed. An `svac_` ID does indicate that a service account was removed.